# Output schemas in a TypeScript MCP server

A tool on a Model Context Protocol (MCP) server is a function that a language model can call. Its output schema tells clients what shape of data the tool will send back. With the TypeScript MCP SDK (version 2.0.0 or higher), such a schema is written with the zod library, and every `.describe()` call attaches an explanation of a field for whoever reads the schema.

The MCP weather server tutorial defines this schema for its `get_alerts` tool:

```typescript
import * as z from "zod/v4";

const alertsOutputSchema = z.object({
  alerts: z
    .array(
      z.object({
        event: z.string().describe("The kind of weather event"),
        area: z.string().describe("The area the alert covers"),
        severity: z.string().describe("How severe the event is"),
        description: z.string().describe("What is happening"),
        instructions: z.string().describe("What people in the area should do"),
      }),
    )
    .describe("Active alerts, empty if there are none"),
});

type Alert = z.infer<typeof alertsOutputSchema>["alerts"][number];
```

Each alert carries five strings: `event`, `area`, `severity`, `description` and `instructions`. The `alerts` array holds the active alerts and has no items when nothing is active.

The result is really a list, yet the outermost value is an object with a single `alerts` key. That wrapper exists for compatibility. A client on protocol version 2025-11-25 or earlier accepts nothing but an object at the top level of an output schema, so a bare array would not work for those clients.

The last line shows a second use of the schema. `z.infer` produces a TypeScript type from it, and indexing with `["alerts"][number]` picks out the type of one array item. Code that builds an `Alert` is then checked by the compiler against the same definition that clients receive.